A procurement manager at a media firm had secured a flat 15% discount across all Claude usage. Her IT colleague began building a spreadsheet to recompute each developer's spend from the Claude apps gateway by hand every month.

One setting in `gateway.yaml` makes the spreadsheet unnecessary. The optional `multiplier` field in the `pricing` block scales every amount the spend meter records, whether that amount comes from list price or from a per-model override row. A value of `0.85` bills 85% of the price:

```yaml
pricing:
  multiplier: 0.85
```

When omitted, `multiplier` defaults to `1`. The value must be greater than 0 and at most 10, and anything above 1 acts as a markup rather than a discount. The `pricing` block needs Claude Code v2.1.227 or later on the gateway server.